Claude for Nonprofits is Anthropic's offering for nonprofit organizations. Anthropic describes it as more than discounted access to Claude: it is the same frontier AI that the world's largest organizations run, set up for how nonprofits work and built with nonprofits. The offering combines nonprofit pricing, skills and plugins for work like fundraising, marketing and hiring, free training, and a network of partners.